**Q: The Zoom meeting UI shows up fine in my Electron window, but the user never gets into the meeting. What usually explains that?**

The Meeting SDK Electron runbook in the partner-built Zoom plugin (Anthropic's knowledge-work-plugins repository) covers this symptom in its fast decision tree. A UI that loads but cannot join points to a wrong role, ZAK or password field, or to invalid meeting data. Check that the role matches the way the person is entering the meeting, since joining or starting calls for role-appropriate credentials. Check the ZAK, the credential used for host start flows when needed, and the password field. Then verify the meeting data, including `meetingNumber`.